A prompt too short to cache gives the Claude Messages API nothing to read back, however faithfully the next request repeats it. The same is true once a cache entry has expired. In both situations the requests match and cache reads stay low or at zero. For a turn that supplied a real `previous_message_id`, cache diagnostics shows this as a `null` `diagnostics` field beside a small `usage.cache_read_input_tokens`, and the checks to make are entry expiry and the minimum cacheable length.